**Q: We switched to a Claude model with a lower token price, yet our monthly total barely moved. What did my math miss?**

It probably left out failures. A task that fails is paid for three times over: you are billed for the tokens of the failed attempt, then for the retry, and then you bear whatever the failure costs downstream. A price-per-token comparison captures none of the extra work, and the bill ends up decided by the tasks the cheaper model can't finish.

When choosing or switching models on Claude Platform, use cost per completed task as the unit, with failed attempts counted in the cost. Measure it on your own traffic for every candidate, and include a stronger model at a lower effort level among those candidates.